Active consent decrees, active investigations, closely known regulators and applicable regulated-industry regimes are among the things Anthropic's Product Counsel plugin wants to know during setup. The same group of questions covers the product itself, its users, and whether the business is consumer, B2B or both, and for an international product it asks which countries weigh most in legal calibration. These questions are found in Part 1 of `cold-start-interview`, a product-legal skill in the anthropics/claude-for-legal repository on GitHub.